Execution and SQL become trivial for an analytics agent, Anthropic's authors say, on one condition: the user's question has been matched to specific, current entities in the data model, and the right way to work with those entities is known. Achieving that match is the central problem, because the difficulty of agentic business analytics stems chiefly from ambiguous data. The argument comes from Anthropic's June 2026 article "How Anthropic enables self-service data analytics with Claude".